# Decision guide: reference skill or task skill in Claude Code?

A Claude Code skill's `SKILL.md` may hold any instructions you like. To decide what to include, start from how you expect the skill to be invoked. The answer points to one of two content types.

| Question | Reference content | Task content |
| :- | :- | :- |
| What does it hold? | Knowledge Claude applies to current work | Step-by-step instructions for one action |
| Example skill | `api-conventions` | `deploy` |

**Choose reference content** when Claude should draw on the material while doing other work. This skill needs only a name, a description and a list of rules:

```yaml
---
name: api-conventions
description: API design patterns for this codebase
---

When writing API endpoints:
- Use RESTful naming conventions
- Return consistent error formats
- Include request validation
```

**Choose task content** when the material is a procedure with a defined sequence. This skill has numbered steps and two additional frontmatter fields:

```yaml
---
name: deploy
description: Deploy the application to production
context: fork
disable-model-invocation: true
---

Deploy the application:
1. Run the test suite
2. Build the application
3. Push to the deployment target
```

In the second file, `context: fork` runs the skill in a subagent context of its own, while the reference skill runs inline with the conversation. The `disable-model-invocation: true` line keeps Claude from starting the deployment automatically, so it begins when you type `/deploy`.